The Teamtailor plugin for Claude is not limited to reading recruitment data; it can also act on candidates and applications. Its marketplace listing names four such actions: moving applications between stages, adding tags, setting custom fields and managing todos. The listing says these leave the data ready for the user's next hiring decision.